**`availableModelsMatch: "exact"` and the default model in Claude Code**

`availableModels` is a list of allowed models in Claude Code's managed settings, the policy an organization's administrators deploy. When `availableModelsMatch` is set to `"exact"`, the list omits the default model, and no listed model can serve as the default, a session that would start on the Default option exits at startup. In this example the missing model is `claude-opus-5-5`:

```text
Claude Code can't start: your organization allows only the models listed in "availableModels", and none of them can be used as the default model (claude-opus-5-5 isn't listed). Ask your administrator to update "availableModels".
```